Suppose a Claude Desktop user has used 42% of a 5-hour limit, 18% of a weekly limit, and $271.40 of a $500.00 monthly spend limit. To have the app display those limits under **Settings > Usage**, an LLM gateway other than a Claude apps gateway returns the JSON below with status `200` when Claude Desktop calls `GET /api/oauth/usage`. The two money amounts are multiplied by 100.

```json
{
  "limits": [
    {"kind": "session", "percent": 42, "resets_at": "2027-01-05T15:00:00Z"},
    {"kind": "weekly_all", "percent": 18, "resets_at": "2027-01-11T00:00:00Z"},
    {"kind": "spend", "group": "monthly", "percent": 54, "resets_at": "2027-02-01T00:00:00Z", "is_active": true}
  ],
  "extra_usage": {"is_enabled": true, "monthly_limit": 50000, "used_credits": 27140, "utilization": 54, "currency": "USD"}
}
```